Auto, when selected in the model picker, routes each new Claude Enterprise chat to one of three models: Claude Haiku 5.5, Claude Sonnet 5.5, or Claude Opus 5.5. It also sets an effort level. Both decisions are based on the first message of the new chat. Members are not locked into the result and can still switch models at any time. The router is in beta for eligible organizations in the unified Claude experience.